A video-tools developer has an agent that starts a render taking several minutes. Once it has finished its other steps, the agent needs a way to say that it is idle until the render is done. His home-made fix is a fake "sleep" tool.

The Claude Messages API provides the wait tool for this. It is the tool the model calls when it has nothing to do until a running tool call has a result. He declares it in `tools`, from the first request of the conversation:

```json
{
  "type": "wait_20261101",
  "name": "wait",
  "max_wait_seconds": 600
}
```

The API itself does not wait after a `wait` call. His code decides when to send the next request. The optional `max_wait_seconds`, from 1 to 86400, sets the longest that one wait may last. The model is told this limit, but the API does not enforce it, so his code must end the wait.